**Q: Forty turns into a cached session, I added one sentence to the system prompt and lost my cache hits on the whole history. The old turns didn't change, so why?**

They didn't change, but what precedes them did. The Claude API renders `tools`, then `system`, then `messages`, and prompt caching matches on the prefix. Your edit to top-level `system` lands ahead of the entire conversation, so every cached turn gets re-processed uncached.

Leave `system` alone and append the sentence to `messages[]` as `{"role": "system", "content": "..."}`. That message sits after the history, so the cached prefix stays intact. It needs no beta header, but it requires a supporting model and platform, such as Claude Opus 5 or Claude Sonnet 5.6. Claude Sonnet 5 doesn't support it.